A biostatistician waiting to run the final analysis asks the data manager when the dataset will stop changing, and who decides that a questioned value is settled.

The clinical-trial-protocol skill in Anthropic's anthropics/healthcare repository describes this process for protocol Section 10.9. Questions about data, called queries, come from two places: the system generates automated queries for missing or inconsistent data, and the monitor generates manual queries during monitoring visits. The site responds by correcting the data or providing an explanation. The monitor or data manager then closes the query after review.

The database has checkpoints at both ends. The sponsor's data management team designs it, and it undergoes user acceptance testing before go-live. Data cleaning repeats until the database is clean. Database lock, the point the biostatistician is waiting for, comes after all queries are resolved and monitoring is complete.